**Does a wildcard in a shell command, like `ls *.ts`, always make Claude Code ask for permission?**

Not since version 2.1.111. In that Claude Code release, read-only bash commands containing glob patterns (wildcards such as the `*` in `ls *.ts`) stopped triggering a permission prompt. The glob change is stated for read-only commands only.

Version 2.1.111 also removed the prompt for a second case: commands that start with `cd <project-dir> &&`, which change into the project directory before running the rest of the line.